**Q: I haven't built the financial model yet, but I'd love a rough number to start from. I assume the initiating-coverage skill in Anthropic's financial-services repo will give me a ballpark valuation and let me fill in the model later?**

It is written to refuse that. Task 3 (Valuation Analysis) depends on the financial model from Task 2 (Financial Modeling). From that model it needs five years of projected free cash flow, with unlevered FCF as the input to the discounted cash flow (DCF) analysis, plus revenue projections, EBITDA projections and terminal-year metrics. If Task 2 is not complete, the skill instructs Claude to stop immediately and tell you that Task 2 must be finished first. Its wording on workarounds is "Do not attempt to proceed or create placeholder valuations."